**Budget review is coming up. How expensive is the jump from `xhigh` to `max` effort on the Claude API?**

It is much larger than the other steps. Effort determines how many tokens Claude spends on a response, and `max` is the top level. When Anthropic sent one prompt at every level on Claude Opus 5.5, three runs gave 655–722 output tokens at `xhigh` and 3,352–6,835 at `max`. That puts `max` at about 5–10 times the output tokens of `xhigh` for that prompt. The ratio for your traffic depends on your prompts and model, so measure it. Run real requests at both levels, read the answers, and use `max` only on the routes where you measure a gain.